**Design note: routing MCP traffic at the gateway by header**

*Context.* A gateway sits in front of several Model Context Protocol (MCP) servers that use the Streamable HTTP transport. The design relies on SEP-2243, created on 2026-02-04, which copies key JSON-RPC fields into HTTP headers such as `Mcp-Method` and `Mcp-Name`. SEP-2243 records the design as accepted, and the current MCP specification is the authority on present requirements.

*What the headers replace.* With routing information only in the JSON-RPC payload, a gateway or proxy cannot choose a destination without deep packet inspection. A load balancer has to terminate TLS and parse the full JSON body to learn something like the tool name or region. The edge loses other capabilities too: rate limiters and web application firewalls (WAFs) cannot key policies on MCP-specific fields, and observability tools see little of MCP traffic patterns.

*What the headers give us.* Intermediaries can route and process each request from its headers, which cuts latency and computational overhead compared with parsing every body.

*Risk: two sources of truth.* The gateway decides from headers, while the MCP server executes from the body. If the two disagreed, a request could be routed as one operation and run as another, which invites security vulnerabilities and errors. SEP-2243 closes this gap by requiring any component that processes the body to reject mismatched requests. The backend servers therefore have to enforce that check, and so does the gateway if it ever processes bodies.

*Matching rule.* Header names are case-insensitive under RFC 9110, and SEP-2243 says MCP clients and servers MUST compare them without regard to case. Gateway rules should likewise treat `Mcp-Method` and `mcp-method` as the same header.